A marketing coordinator needs a live view of her numbers, but she cannot code and the data team's queue is long. At Chronograph, a portfolio monitoring and analytics company using Claude Enterprise, people without technical backgrounds stopped waiting in that queue. Anthropic's case study reports that Chronograph's non-technical teams build real-time dashboards themselves. They use Claude Artifacts together with shared prompts that understand the company's business systems and data relationships, and this eliminated bottlenecks at the Analytics team. Chronograph's previously siloed systems, namely HubSpot, Notion, Gmail and Google Calendar, now work together through Claude's MCP integrations. MCP stands for Model Context Protocol, and its ability to connect multiple business systems was one reason Chronograph chose Claude Enterprise.